**Q: Can I get the default `/loop` upkeep routine in Claude Code on a steady timer? The gaps keep changing.**

Yes, pass an interval and no prompt. A bare `/loop` runs the built-in maintenance prompt (unfinished work, then the branch's pull request, then cleanup) at an interval that Claude chooses dynamically, so the delays vary. Supplying an interval puts the same prompt on a fixed schedule:

```text
/loop 15m
```

If a `loop.md` file exists, both forms run it in place of the built-in prompt. The maintenance prompt and dynamic intervals need Claude Code v2.1.248 or later on Amazon Bedrock, Claude Platform on AWS, Google Cloud's Agent Platform and Microsoft Foundry, or when feature-flag fetching is off.